A design student named Oskar has just installed Claude Desktop on a fresh Mac. He assumes that the app ships with a virtual iPhone, and he wants to know what else to set up before asking Claude to run his class project.

He is after the iOS Simulator pane in Claude Code Desktop, a public beta that shows an app running in Apple's iOS Simulator beside the conversation. Three things need to be in place before he starts a session:

- Claude Desktop v1.24012.0 or later
- A Mac running macOS 15 or later
- Xcode with the iOS platform installed

Xcode is the piece that Oskar is missing. The pane relies on Apple's simulator tooling, which the desktop app does not bundle, and the simulator devices come from Xcode with its iOS platform.